Each time an office manager pastes rewritten text into the company handbook, the numbered list restarts at 1 and the font changes. She also has a blank policy template to complete, and she expects to spend the afternoon reapplying heading styles by hand.

Claude for Word, an add-in for Microsoft Word available on Pro, Max, Team, and Enterprise plans, avoids that cleanup in both cases. For the handbook, she selects the passage and tells Claude what to change; Claude edits the selected text while preserving the surrounding styles, numbering, and formatting. For the template, she asks Claude to fill it in, and the drafted content inherits the document's own heading and paragraph styles instead of arriving with foreign formatting.